`~/.claude/plugins/config/claude-for-legal/product-legal/CLAUDE.md` is the file in which the Product Counsel plugin (`product-legal`) of Anthropic's claude-for-legal repository keeps its configuration. The plugin's setup step, the cold-start interview, writes it from the interview and past launch reviews. Updating the plugin leaves this configuration intact, which means that setup only has to be run once:

```
/product-legal:cold-start-interview
```